**Setting up the Claude API in a TypeScript project**

The Claude API's TypeScript SDK ships as one npm package. Add it to a project with:

```bash
npm install @anthropic-ai/sdk
```

The package's default export is the client class, `Anthropic`. Constructing it without arguments makes it find credentials in the environment: the `ANTHROPIC_API_KEY` variable, or the `ANTHROPIC_AUTH_TOKEN` variable, or a profile created by running `ant auth login`. For local development, this no-argument form is the preferred one, and a key should not be hardcoded.

A first request goes through `client.messages.create`. The example below passes a model ID, a `max_tokens` value and a `messages` array with a single user turn, then prints the answer.

```typescript
import Anthropic from "@anthropic-ai/sdk";

const client = new Anthropic();

const response = await client.messages.create({
  model: "claude-opus-5-6",
  max_tokens: 16000,
  messages: [{ role: "user", content: "What is the capital of France?" }],
});

for (const block of response.content) {
  if (block.type === "text") {
    console.log(block.text);
  }
}
```

The loop at the end is there for a reason. The reply's `content` field is not a string. Its type is `ContentBlock[]`, and `ContentBlock` is a discriminated union, meaning a set of block shapes told apart by their `type` field. TypeScript allows access to `.text` only once the code has established that the block's `type` is `"text"`. A shortcut such as `response.content[0].text` skips that check, and the compiler reports an error on it.